What happens after a Claude Messages API request lists two Agent Skills in its `container`? Names and descriptions reach Claude first, through the system prompt. The files of both Skills are then copied into the container where the code execution tool runs. Whichever Skill is relevant to the request gets loaded and used automatically, and for a complex workflow the two can combine. In order, those stages are called metadata discovery, file loading, automatic use and composition.